**Prompt caching with async tools (Claude Messages API)**

Prompt caching is supported when a Claude Messages API conversation uses async tools, whose calls can keep running and accept results later. A result delivered later in the conversation is called a late result. It goes at the end of `messages`, after the content from earlier requests, so it usually changes nothing that is already cached. The word "usually" matters: certain situations, such as an empty response just before the late result, can still invalidate part of the cache.